**Writing grading criteria inline or in a file**

Grading criteria for a Managed Agents outcome (beta, Claude API) can be typed directly into the request, up to a maximum of 262144 characters. Markdown and plain text both work, since the grader reads the content as freeform text. Criteria already uploaded through the Files API are referenced by `file_id` under `type: "file"` instead. Either object is the `rubric` of a `user.define_outcome` event in the `initial_events` of `POST /v1/deployments`. The inline form looks like this:

```json
"rubric": {"type": "text", "content": "- Covers all three regions\n- Includes a summary table"}
```